**Q: On our self-hosted runner, Claude Code prints a warning and some of a plugin's pre-approved tools are off. The config folder is copied in, the same as always. How do we get the tools back?**

The copied config folder is the trigger. Claude Code 2.1.361 (January 6, 2027) changed sessions with a copied config folder, as on self-hosted runners: some plugins' pre-approved tools may turn off, with a warning.

They stay off until you complete two steps:

1. Update or reinstall the plugin on the runner's host.
2. Restart the runner.

Both steps are required. Only some plugins may be affected, so others on the same runner can keep their pre-approved tools.